# How to correct the Claude SCIM email mapping in Microsoft Entra ID

Use this procedure on a Claude Enterprise plan or a Console organization with SCIM provisioning when the email that SCIM provisioned differs from the email that single sign-on (SSO) sends at login.

## 1. Open the right app

The change is made in the SCIM provisioning app, not the SSO/OIDC app. In Entra Admin Center, go to **Enterprise applications**, which is Microsoft's name for integrated apps and has nothing to do with your Claude plan. Search for the Claude app that has a **Provisioning** section. App registrations, where the SSO/OIDC app lives, is a frequent wrong turn.

## 2. Edit the mapping

1. Click Provisioning → Edit provisioning → Attribute mappings.
2. Click the row whose SCIM attribute is `emails[type eq "work"].value`.
3. Set **Source attribute** to whatever SSO sends, typically `mail`.
4. Review the `userName` mapping and update it if needed.
5. Click "Save."

## 3. Force a full sync

An incremental sync will not update the emails. On the Provisioning overview page, click **Restart provisioning**, wait for the sync to complete, and check the provisioning logs for emails in the corrected format.

## 4. Test the result

Take a sample of provisioned people and confirm that each email in the provisioning log has the format that SSO sends. Then ask an affected person to clear browser cookies for claude.ai and log in through SSO. They should land directly in your organization's workspace.

If the emails are updated and the person still can't log in, look for rogue free orgs or ghost accounts (seats provisioned earlier under the wrong email), clear cookies, and retry.